"Can't we just use the password?" asks an office manager at a fabrication shop who wants a document system connected and finds a password simpler than anything else on offer.

In the Claude for Manufacturing plugin, the custom-connector skill accepts tokens and OAuth only, and never a password. Its reasoning compares the two kinds of secret. A password is a standing secret with no expiry and no scope. A token can be scoped, rotated and revoked, and none of those actions touches anything else the account can do. So the document system connection should authenticate with a token or through OAuth, and the office manager's password stays out of the setup entirely.